Sellers on a used-bike marketplace pick the Claude option while adding its connector, then land on an email-and-password form. The marketplace's authorization server is ignoring the parameter that reports their choice.

In sign-up from a connector, clicking **Continue with Claude** in Claude's dialog box adds `idp_hint=claude` to the request that Claude sends:

```text
https://auth.example.com/authorize?response_type=code&client_id=CLAUDE_CLIENT_ID&...&idp_hint=claude
```

`CLAUDE_CLIENT_ID` is the client ID that the marketplace's server uses for Claude, not the client ID of its OAuth app. The `idp_hint=claude` parameter asks the server to sign the person in with Claude and skip the login form. When a seller clicks **Use a different login**, the parameter is absent, and a logged-out seller sees the login page.

Signing in with Claude is a Beta Service, so its endpoints, parameters and behavior can change.